`list_sessions()` is a Claude Agent SDK function imported from `claude_agent_sdk` in Python (v0.1.51 or later). It scans the transcript directory of a project and returns metadata for every session found there, sorted newest first.

```python
from claude_agent_sdk import list_sessions

sessions = list_sessions(directory=DEMO_DIR)
```

`DEMO_DIR` is the project directory, the same path that the conversations used as their `cwd` option.